**Q: I copied Zoom's sample code into my React app and it sort of works. What should I fix before shipping it?**

The `zoom-meeting-sdk-web` skill, part of the partner-built Zoom plugin in anthropics/knowledge-work-plugins, lists React gotchas from Zoom's official Meeting SDK for Web samples. Three of them come with a direct fix.

1. Calling `createClient()` in the component body reruns it on every render, so persist the client with `useRef`.
2. The sample reaches the DOM directly with `getElementById`. In production, use `useRef<HTMLDivElement>` instead.
3. With no error state, failures are silent. Add `useState` for error handling.

```tsx
type ZoomClient = ReturnType<typeof ZoomMtgEmbedded.createClient>;

const clientRef = useRef<ZoomClient | null>(null);
const containerRef = useRef<HTMLDivElement>(null);
const [error, setError] = useState<string | null>(null);
```